At a university research institute on a Claude Enterprise plan, an administrator named Helga set up automatic seat creation from Google Workspace using staff members' alias addresses, because those look tidier. Staff now sign in with Google and cannot reach their seats.

Helga has hit the most common Google Workspace SSO/SCIM mismatch: SCIM provisioning sends an alias while SAML single sign-on sends the primary email. The reverse also happens. Claude needs an exact string match, so the two never line up. Google's `primaryEmail` attribute is the most reliable source and is recommended for both SCIM and SAML. The alternatives are weaker: email aliases are sometimes mapped in SCIM by mistake, custom schema fields can be blank for some people, and organization-unit-derived addresses are rarely used, in complex org structures. The same advice holds for Console organizations that use SCIM.